Typing `/` in the message box of claude.ai or the Claude desktop app lets you pick a skill yourself: type the character and select the skill you want. A skill is a directory of instructions, scripts, and resources for a specific task. Manual selection is optional, because you can also describe your task and Claude loads a skill when the task matches its description. That automatic loading applies to skills that are turned on.